**Sharing a static prefix across separate tasks**

When an agent on the Claude Messages API handles many tasks with the same long system prompt, each new task should read that static prefix from the prompt cache rather than write it again. The way to get this is to wrap the prompt string in a text block carrying `"cache_control": {"type": "ephemeral"}` and to send `system` as a list holding that block. This marker is called an explicit cache breakpoint. In Python:

```python
client.messages.create(
    model=model,
    max_tokens=4096,
    system=[{"type": "text", "text": SYSTEM_PROMPT, "cache_control": {"type": "ephemeral"}}],
    messages=messages,
)
```